When a seat tier in Claude for Government cannot take another user because all of its allocated seats are filled, the value responsible is the tier's **Limit**, shown on the Seats page. Assignments to a tier can never go beyond that number. Not every tier has this cap, however. A self-managed tier carries a **Limit** only when one has been set for it, so an organization may have self-managed tiers with no seat limit.